**Can you fix the thinking budget in Claude Code?**

Whether a set number of thinking tokens is possible depends on the model. With adaptive reasoning in charge of how deeply a model thinks, the figure in a positive `MAX_THINKING_TOKENS` value is disregarded by Claude Code. No fixed-budget mode exists for Opus 4.7 and later, Sonnet 5 and later, Haiku 5.5, or Fable models, all of which reason adaptively at all times. Opus 4.6 and Sonnet 4.6 do offer one, and this variable switches to it:

```
CLAUDE_CODE_DISABLE_ADAPTIVE_THINKING=1
```